A real-estate startup stores listing photos and floor-plan PDFs in a public bucket. Its developer hopes to hand Claude a link to each one, or to upload a brochure once and refer to it in later calls. The app reaches Claude through Claude Models on Google Cloud (Google managed), the offering that Google operates as part of Google Cloud's Agent Platform.

Neither approach is available there. That offering doesn't support two input sources: the Files API, and URL sources for images and documents. The listing app therefore can't be designed around links or Files API uploads while it runs on this offering.

Size also matters when the app sends many photos or long brochures: Agent Platform limits request payloads to 30 MB, and large documents or many images can reach that limit before the token limit.